**Lesson: where Auto mode's safety check and longer tasks reach after v6.28899.2**

In a third-party (3P) deployment of Claude Desktop, an administrator needs to know when Auto mode's safety check acts and what can raise usage on the organization's provider. Version 6.28899.2 (2026-11-19) shows that the check can apply even when nobody picked Auto mode.

**When someone picks it.** The release offered Auto mode on Opus 4.6 and Sonnet 4.6 with Bedrock, Vertex AI, Foundry or a Claude apps gateway. It could be selected in Code, and in Cowork where `autoModeEnabled` is `true`, but it wasn't the default on these models.

**When Claude enters Plan mode.** Claude can enter Plan mode by itself. On Opus 4.6 and Sonnet 4.6 with those providers, the safety check then decided on shell commands where a person was previously asked. To keep the prompts, set `autoModeEnabled` to `false`, which ends Auto mode on every model and not only these two.

**When Claude uses the built-in browser.** With `builtinBrowserEnabled`, wherever Auto mode is available, each click and drag was sent to the check regardless of permission mode. The provider ran every check, adding usage, and a click with no verdict was refused.

**When a scheduled task loops.** Separately, scheduled Cowork tasks began stopping at 10,000 turns instead of 100. Long tasks could finish, and a task caught in a loop could consume far more tokens. The pair `inferenceMaxTokensPerWindow` and `inferenceTokenWindowHours` stops such a task, though cached tokens aren't counted toward the limit.